# Design Note: Where Inputs Come From in Claude Workflows and Agents

The user experience of an application built on Claude depends heavily on how its inputs are produced. This note compares the two main patterns on that point.

**Workflows need known inputs.** A workflow is a predefined series of calls to Claude, and the exact inputs to the flow must be known. The result is generally a more constrained user experience. A workflow is also far less flexible than an agent, since it is dedicated to solving specific types of tasks. A workflow built to translate product descriptions needs a description and a target language, and it serves that task alone.

**Agents can produce their own inputs.** In the agent pattern, Claude is given a set of basic tools and is expected to devise a plan for completing the task with them, handling challenges creatively instead of following a path laid down by the developer. An agent can build its own inputs from what the user asks, and it can request more input when it needs it. A user who writes "get our spring products ready for the new market" has not named a language, and an agent is able to ask for one.

**Consequence for the design.** An agent permits a more flexible user experience and far more flexible task completion, because Claude can combine the available tools in unexpected ways to cover a wide variety of tasks. That flexibility comes with a lower successful task completion rate than a workflow offers.